`write:ip_allowlist` is the only Enterprise Admin API key scope that lets a Claude Enterprise organization replace its IP allowlist through the Admin API (beta). It permits reading the list as well. Two other scopes give access without the ability to replace. `read:ip_allowlist` allows reading the list, and `read:org_audit` allows reading the list plus other organization data. A key needs one of these three scopes to use the feature.